# Design note: one override script for the Claude API and Claude Platform on AWS

Our script calls Set Workspace Rate Limits on two platforms. The path and the `limits` body are identical on both, while the host and authentication differ, so only those parts are switched.

On the Claude API, the host is `api.anthropic.com` and the API key travels as a bearer token:

```bash
curl https://api.anthropic.com/v1/organizations/workspaces/$WORKSPACE_ID/rate_limits/$RATE_LIMIT_ID \
    -H 'Content-Type: application/json' \
    -H 'anthropic-version: 2026-10-21' \
    -H "Authorization: Bearer $ANTHROPIC_API_KEY" \
    -d '{"limits": [{"type": "fast_itpmca", "value": 0}]}'
```

On Claude Platform on AWS, the host contains the region, curl signs the request with AWS credentials, and two more headers carry the session token and the workspace ID:

```bash
curl https://aws-external-anthropic.$AWS_REGION.api.aws/v1/organizations/workspaces/$WORKSPACE_ID/rate_limits/$RATE_LIMIT_ID \
    -H 'Content-Type: application/json' \
    -H 'anthropic-version: 2026-10-21' \
    --aws-sigv4 "aws:amz:$AWS_REGION:aws-external-anthropic" \
    --user "$AWS_ACCESS_KEY_ID:$AWS_SECRET_ACCESS_KEY" \
    -H "x-amz-security-token: $AWS_SESSION_TOKEN" \
    -H "anthropic-workspace-id: $ANTHROPIC_AWS_WORKSPACE_ID" \
    -d '{"limits": [{"type": "fast_itpmca", "value": 0}]}'
```

**Parsing success.** The endpoint answers with a `WorkspaceRateLimit` object, which is the targeted group's entry after the request has been applied. Its shape matches what `GET /v1/organizations/workspaces/{workspace_id}/rate_limits` returns, so the script reuses the entry parser it already has for reading a workspace's limits.

**Handling failure.** The script has two error branches. One matches `sandbox_egress_restricted`, a code that arrives with HTTP status 403 and is read from `error.details.error_code` in the response body. The other catches the general HTTP errors, which any method of the API can return. Both branches print the status, and the first also prints the code.